**I'm curious about the model-by-model numbers. How much did accuracy move at Pensive when it changed Claude versions?**

Anthropic's case study on Pensive, an AI teaching assistant company, gave figures for two models. Switching to Claude 3.5 Sonnet showed a 20% increase in grading accuracy and a 15% increase in accuracy when converting PDFs into interactive worksheets, the conversion Pensive relies on to build an accurate AI tutoring experience. The case study's summary list states the gain as 15-20% higher accuracy in converting PDFs to interactive worksheets after the switch. It also reported an additional 5% accuracy improvement with Claude 3.7 Sonnet.